Five elements must be present in a Data Processing Agreement or Addendum under GDPR Article 28, as Anthropic's legal plugin lists them: a defined scope and term of processing, a specific description of what processing will occur and why, the categories of personal data involved, the categories of people whose data is processed, and the controller's instructions and oversight rights. They form the "Required Elements" part of the DPA Review Checklist in the plugin's compliance-check skill, which assists legal workflows and calls for review by qualified legal professionals.